Twelve Claude models can have refused Messages API requests retried by the SDK on the Claude API. They are Fable 5.2, 5.1, and 5; Mythos 5.2, 5.1, and 5; Opus 5.6, 5.5, and 5; Sonnet 5.6 and 5.5; and Haiku 5.5. The same twelve apply on Microsoft Foundry when it's hosted on Anthropic, and on Claude Models on Google Cloud under either Anthropic or Google management. The feature is client-side fallback, and it's in beta on all of these platforms.